# Troubleshooting: sessions don't start on a runner with the Anthropic git proxy

**Applies to:** Claude Code self-hosted environments (public beta, Team and Enterprise plans), on runners started with `--use-anthropic-git-proxy`, the flag that asks Anthropic to serve git for each session.

**Symptom:** A session fails to start, and the runner's log holds a git error naming an `api.anthropic.com` address that contains `/git_proxy/`. A session can't start on such a runner unless Anthropic serves its git.

**Diagnosis:** From Claude Code v2.1.267, the runner logs one of two lines per session: `[runner:session]` with `governed git ACTIVE` (served), or `[runner:warn]` with `the server withheld Anthropic-managed git for this session` (not served). Match what you find:

* **Neither line.** If the runner is older than v2.1.267, update it.
* **The `withheld` line, with a repository outside github.com.** One repository on another host, such as GitHub Enterprise Server, leaves the whole session unserved, its github.com repositories included. Turn `--use-anthropic-git-proxy` off for that environment's runners.
* **The `withheld` line, with everything on github.com.** Send the session ID from that line to your Anthropic account team; Anthropic records the reason on its side. A runner that worked earlier can log this line although you changed nothing.
* **`remote: access denied by the git proxy`.** Anthropic serves the session but refused it, for example because organization policy denies the session git access or the session isn't authorized for the repository. The remainder of the line gives the reason.
* **`GitHub authentication required. Please reconnect your GitHub account.`** The clone failed because the session's creator lacks a working GitHub connection on claude.ai. Ask that person to connect or reconnect GitHub in their claude.ai settings.